Microsoft Foundry has two model lists for keep-tail compaction, chosen by where the deployment is hosted. The feature, in beta on the Claude Messages API, summarizes older turns and has recent ones resent word for word. Hosted on Anthropic, Foundry uses the same 17 models as Claude Models on Google Cloud (Google managed). Hosted on Azure, it lists Claude Opus 5.5, Opus 5, Opus 4.8, Sonnet 5.6, Sonnet 5.5, Sonnet 5 and Haiku 5.5, and nothing else.